**Identifying the server, method and message in an MCP trace**

To learn which MCP server the Claude API contacted, read `anthropic.mcp.server.name` (its `name` in the request's or agent's `mcp_servers`), `server.address` (the `url` host) and `server.port` (the `url` port, or the scheme's default). The method is in `mcp.method.name`, and the MCP version the API sent is in `mcp.protocol.version`. Notifications lack `jsonrpc.request.id`, and only `tools/call` spans have `gen_ai.tool.name`. A JSON-RPC error code returned by the server, like `-32602`, goes in `rpc.status_code`. `network.protocol.name` is `http` and `network.transport` is `tcp`. All of these belong to the API's OpenTelemetry MCP client spans.